`event.data.type` tells a Claude Managed Agents webhook handler which kind of event arrived, and the handler switches on it. Each branch reads the ID field named for the resource: `data.session_id` for `session.status_idled`, and `data.vault_credential_id` for `vault_credential.refresh_failed`. In this Python example, `event` comes from `client.beta.webhooks.unwrap()`, and `notify_user` and `alert_oncall` are your own functions.

```python
data = event.data
match data.type:
    case "session.status_idled":
        session = client.beta.sessions.retrieve(data.session_id)
        notify_user(session)
    case "vault_credential.refresh_failed":
        alert_oncall(data.vault_credential_id)
```